Data export is the way to keep a copy of your chats before a personal Claude account migrates to a Team or Enterprise organization. Run the export from the personal account and download the file before you start the move, because that export's link stops working once the account closes. The export doesn't contain the original files you uploaded.